An Admin API key cannot be used to manage federation rules in the Claude API. The credential that works is an OAuth access token carrying the `org:admin` scope, and it is needed for reading as well as for making changes. This condition covers all eight operations under `/v1/organizations/federation_rules`: create, list, get, update and archive for rules, plus add, list and remove for the workspaces of a rule.